# Design note: mod failures in Claude Code are quiet, so look for the record

**Behavior.** Claude Code keeps a session running when a mod breaks. A mod reaches Claude Code as a hooks module containing hooks, and a failure in the module or in one hook leads Claude Code to skip it and continue.

**Consequence for authors.** From the outside, a broken mod and an idle mod can be hard to tell apart. There may be no new command, no drawing and no change in behavior, so a session that keeps working says little about the mod's health.

**Signal 1: the line that names the mod.** Claude Code writes a single line in situations such as a code error that blocks loading, a skipped hook, or another mod's refusal. Whether it ends up in the transcript, the debug log or stderr depends on the kind of session.

**Signal 2: the `mods active` line.** Open `/plugin` in the session. If nothing from the mod appears and its name is absent from that line, the hooks module never loaded.

**Signal 3: the refusal record.** When the module was refused by Claude Code, the debug log explains why in a fixed pattern of `hooks module`, then the mod's name, then `not loaded:`, then the reason. A mod loaded with `--plugin-dir` could produce this:

```text
hooks module first-mod@inline not loaded: disableAllHooks in managed settings
```

The text after `not loaded:` is the part to look up. In this example, it shows that the organization turned off hooks from installed plugins.